Priya built a plugin that helps accountants reconcile invoices and sent it to Anthropic's directory. The portal now shows a version that didn't pass. She can't tell whether the whole effort has been turned down or whether she only needs to push another commit.

The plugin's **Review** tab in the developer portal at claude.ai/directory/manage answers this. A rejected submission says that the version was not approved, and only a rejected submission shows **Resubmit for review** on that tab. If the button is missing, the submission wasn't rejected.

Two things cause a rejection: a reviewer's decision, or a failed security scan on a plugin that has never been published. Priya's plugin has never gone live, so a failed security scan alone would reject it. Checking first matters because the directory stops scanning a rejected submission.